**Planning memo: tool call counts for each stage of a repository assistant**

The assistant has three stages that call the Claude API through the Python SDK. Each stage needs a different number of tool calls per response, where several calls in one response are known as parallel tool use.

*Lookup stage.* This stage uses standard function calling to fetch independent facts, such as an issue and a build status. It runs on a Claude 4 or later model, and its system prompt carries this line to encourage parallel calls: "For maximum efficiency, whenever you need to perform multiple independent operations, invoke all relevant tools simultaneously rather than sequentially."

*Exploration stage.* A custom coding agent on Claude Fable 5.1 works through a long loop with bash and a text editor. Claude Fable 5.1 may make fewer parallel calls than earlier models, and the effect shows most in long loops where the next reads are only implied. Computer use is another such setting, while standard function calling is unaffected. The plan adds an instruction to batch independent tool calls in the agent loop.

*Labeling stage.* The final stage must record one label, so it needs exactly one call:

```python
client = Anthropic()

response = client.messages.create(
    model="claude-opus-5",
    max_tokens=1024,
    tools=[
        {
            "name": "apply_label",
            "description": "Apply one label to the issue",
            "input_schema": {
                "type": "object",
                "properties": {"label": {"type": "string"}},
                "required": ["label"],
            },
        }
    ],
    tool_choice={"type": "any", "disable_parallel_tool_use": True},
    messages=[{"role": "user", "content": "Label this issue: the build fails on startup."}],
)
```

Claude Opus 5 suits this stage because it supports forced tool use, which lets a request require a tool call. A model without forced tool use returns a 400 error for the `any` type. If this stage moves to such a model, it has to use type `auto` with the same flag and accept at most one call.